# Runbook: keeping your copy of Anthropic's ZDR eligibility list current

**Purpose.** If your company offers zero data retention (ZDR) to its end customers on Claude Platform and matches them against Anthropic's eligibility list, the copy you hold can go out of date. Anthropic can add companies and remove them, and every such change produces a new version with its own `elst_` ID. A mark, the `efs_edc_20261119` entry in `policy_attestations` on an end customer's user profile, names the version that you matched against.

**Procedure**

1. Repeat the first request of the API download for the list.
2. Compare the version ID with the ID that you hold.
3. If the two are the same, there is no new version and nothing to download.
4. If they differ, download the new file.
5. Match the end customers you haven't marked yet against the new file, and mark the eligible ones with the new ID.

**Leave existing marks alone.** Neither a new version nor a retired one alters a mark that you already made. The job doesn't need a loop that sends old marks again with the latest ID.

**Handle retirement.** Anthropic can retire a version. When `POST /v1/user_profiles/{id}` is sent with a retired version's ID to mark an end customer, the response is a `400` error. Swapping the ID in the request isn't the whole fix: match that end customer against the newest version, and then mark them with that version's ID.

**Request header.** Marking is a beta operation. Send `platform-efs-attestation-2026-11-05` in the `anthropic-beta` header, and leave out any beta whose name starts with `user-profiles-`.